.claude/skills/ is the project folder where a hand-written Claude Code skill goes, as a markdown file. The simplest possible verification skill is a few lines of frontmatter plus a body of instructions. The example in Delba de Oliveira's July 22, 2026 article has the fields name, description and allowed-tools, and it begins like this, with the body starting after the second `---`:

```
# .claude/skills/verify-log-hygiene/SKILL.md
---
name: verify-log-hygiene
description: Check that error logs include the request ID and never
  include the request body. Use when the diff touches error handling
  or logging.
allowed-tools: [Read, Edit, Grep]
---
Read the error-handling paths in the current diff.
```